**Q: I'm new to the Zoom plugin for Claude and have been reading its REST API skill. When my question goes beyond endpoints, say tokens or live events, which other skills does it send me to?**

The `build-zoom-rest-api-app` skill, part of the partner-built Zoom plugin in anthropics/knowledge-work-plugins, lists four related skills, each tied to a use. For implementing OAuth flows and managing tokens, it names `zoom-oauth`. Deep webhook implementation and the event catalog belong to `zoom-webhooks`, while `zoom-websockets` covers WebSocket event streaming. Cross-product patterns and community repos are found under `zoom-general`. A token question therefore goes to `zoom-oauth`, and a live-events question goes to `zoom-webhooks` or `zoom-websockets`, depending on how you receive the events.